**Q: What does Claude need from me before it can build course materials? Just a topic?**

A topic alone is not the required context. To create custom course materials, Claude needs the content you are working from: photos of your handwritten notes or equations, or any relevant course materials that already exist. In Claude Academy's example for educators, the instructor uploads two files, the handwritten notes as a JPEG image and the class syllabus as a PDF. Gather the pages you want converted, photograph them, add any existing course documents that bear on the material, and upload them to the Claude chat along with your description of the LaTeX document you want.